**If my Claude Managed Agents agent uses an MCP server, do I have to give up the `agent_toolset_20260401` tools?**

You can keep both. In the `POST /v1/agents` body (beta header `anthropic-beta: managed-agents-2026-04-01`), an `mcp_toolset` entry can share the `tools` array with `agent_toolset_20260401`. An agent that declares a server in `mcp_servers` also lists this entry, and its `mcp_server_name` matches the server's `name`, here `my-tools`. The fragment below turns both web tools off. It also sets the `auto` permission policy, under which a call can pause for your approval; answer `deny` when nobody is watching the run.

```json
"mcp_servers": [
  { "type": "url", "name": "my-tools", "url": "https://my-mcp-server.example.com/sse" }
],
"tools": [
  {
    "type": "agent_toolset_20260401",
    "default_config": { "permission_policy": { "type": "auto" } },
    "configs": [
      { "name": "web_fetch", "enabled": false },
      { "name": "web_search", "enabled": false }
    ]
  },
  { "type": "mcp_toolset", "mcp_server_name": "my-tools" }
]
```